Letting Claude cite every claim is the reason one Claude marketplace listing gives for the contents of its search results. Along with an extract that is relevant to the query, every result carries the publication date, the URL and the title. The listing that makes this claim belongs to the AWS Web Search plugin, which brings Claude web results from an Amazon-operated index.